A developer of a literature-review agent for materials scientists needs a first number for limiting the planning model's output. The agent runs the advisor tool (beta, type `advisor_20260301`) on the Claude Messages API, where an executor model consults a stronger advisor model, and `max_tokens` on the tool definition caps each advisor call.

The recommended starting value is 2048. Anthropic measured these results on a hard reasoning benchmark with n = 40 per configuration:

| `max_tokens` | Mean advisor output tokens | Calls truncated |
| --- | --- | --- |
| unset | about 4,200 to 5,900 | n/a |
| 2048 | about 630 to 840 | about 0% |
| 1024 | about 370 to 480 | about 10% |

At 2048, output dropped roughly 7x with no detectable loss of quality. The minimum, 1024, reached roughly 10x but cut off around one call in ten. The developer should start at 2048 and validate on real review tasks.